Priya teaches an online coding bootcamp and has installed the Zoom plugin for Claude from the anthropics/knowledge-work-plugins repository. Her class tool fails when students sign in with Zoom, and she is unsure what to type to start troubleshooting.

The plugin's `debug-zoom` skill is invoked with this usage form:

```text
/debug-zoom $ARGUMENTS
```

`$ARGUMENTS` stands for whatever text follows the command. The skill's argument hint says what belongs there:

```text
argument-hint: "<symptoms, error, or failing flow>"
```

Priya can therefore describe what she observes, paste an error, or name the flow that breaks. In her case she names the flow and the symptom:

```text
/debug-zoom students cannot finish signing in with Zoom in my class tool
```

Any one of the three kinds of input matches the hint.